The testing rules in the anthropic-sdk-typescript `CLAUDE.md` say that a behavior change comes with a test that fails before the change and passes after it. Behavior is tested through the public API with HTTP mocked. For code that shapes a request, the test asserts on the wire request: method, path, headers and body. The generated tests for API methods only check shapes against the mock server, so a behavior test for hand-written code goes in a hand-written file.